Intake & Assessment, the first subskill of the Prior Authorization Review Skill in Anthropic's anthropics/healthcare repository, lists three required MCP servers, connectors that give Claude tools for healthcare data validation. The NPI MCP Connector handles provider verification. The ICD-10 MCP Connector validates diagnosis codes. The CMS Coverage MCP Connector searches for and retrieves coverage policies. All three are prerequisites of the subskill.